Live content from a known page can be brought into Claude's context during a Claude API request. A user might paste a link to a product announcement and ask for a summary of what the page says right now. Fetching and reading that exact URL is the job of the web fetch tool, which Anthropic runs on its side. One caution applies: when Claude fetches from a site, the site's publisher might retain any parameters passed in the URL, even in a configuration eligible for Zero Data Retention (ZDR).